Running your own builds of the Claude Enterprise MCP tunnel images on Docker Compose, such as ones that trust a forward proxy's CA, takes a registry sign-in on every host and an edit to `.env`. Each image that you built is identified by its repository and digest, joined as `<repository>@<digest>`. A custom `tunnel-client` goes in `TUNNEL_CLIENT_IMAGE`. A custom `tunnel-gateway` goes in `PROXY_IMAGE`.